An engineer finishes nine rounds of tuning a Claude-based invoice extractor. Round nine is what sits in the repository, round seven scored best on the test cases, and round eight has the most impressive gain on the cases she read while iterating. Her manager wants one number and one version.

The `/claude-api hillclimb` workflow answers both. When the loop ends, the codebase is put at the version that won on the test split, so she restores round seven. The headline result is the test-score delta between baseline and winner.

Both scores already exist from the per-round runs, so she takes them from there. Improvement on the train split, the cases read during iteration, is supporting detail. She reports each test score with a confidence interval, and if the delta is within noise of zero she says so plainly and recommends not merging.